**Q: There are now two copies of `ca.key` from my Claude Enterprise MCP tunnel install on Docker Compose. Delete both for safety?**

Keep one of them. With the "Your own CA" option, the copy in `data/own-ca` has to stay, because the setup component reads it.

What you do with the other copy depends on where the certificate authority (CA) came from:

* **You created the CA for this install:** move `ca.key` out of the directory where you generated it and into your secrets manager.
* **You reused an existing CA:** delete your working copy of `ca.key`.

Do this after setup finishes with `init completed successfully`. The remaining key is readable by anyone who can read `data/`.